**The mark and the number of approvals in pr-review-crew**

The mark is a check run named `review-crew / mark` that Anthropic's pr-review-crew quickstart records on the head it describes. The approval check `review-crew / people` takes the number of approvals it needs from the mark for the current head, and it waits until the crew has marked that head. Whenever GitHub's own list of changed files touches a critical area, the number is two. That list is read with old file names included.